**Q: How is the risk/benefit part organized in protocols drafted with Anthropic's clinical-trial-protocol skill?**

It has three subsections. The clinical-trial-protocol skill is a Claude Code skill in the anthropics/healthcare GitHub repository that drafts preliminary trial protocols for drugs and devices. Its Step 2 file, "Clinical Protocol Foundation" (`02-protocol-foundation.md`), tells Claude to write protocol Section 2.3, Risk/Benefit Assessment, as:

- A. Known Potential Risks
- B. Known Potential Benefits
- C. Assessment of Potential Risks and Benefits

Subsections A and B each separate immediate items from long-range ones. Subsection C covers the risk-benefit balance and the strategies for minimizing risk. Section 2.3 sits inside the protocol's Introduction, after the study rationale and the background.